**Q: Which files does launch-your-agent's `/wrap-up` read?**

The `wrap-up` skill in anthropics/launch-your-agent begins by having Claude read the build state from `./my-agent/`, the folder that `/launch-your-agent` leaves behind after building a Claude Managed Agent. It names these items:

- `build-sheet.json`
- `IDS.env`
- `NEXT-DIRECTIONS.md`
- `outcome.md`
- `evals/`
- the existing `agent-overview.html`

Reading them is the first step, done before Claude produces any part of the wrap-up. The `agent-overview.html` file is the overview page left from the build, and the skill later refreshes it and opens it in the founder's browser.